Testing from inside your own network, or with credentials attached, is the wrong way to check that Anthropic can fetch the public keys of an Idira Secure Workload Access (SWA) trust domain. For Claude API federation, send the requests from outside and unauthenticated. Start with the trust domain's `/.well-known/openid-configuration` document and compare its `issuer` with your issuer URL; they must be identical. Next, confirm that a non-empty `keys` value comes back from the URL that the document lists as `jwks_uri`.